A freelance developer named Tobias opened a fresh terminal this morning and can't remember whether his Zoom credentials are loaded in it. He would like to find out before starting work.

The zoom-mcp runbook in the partner-built Zoom plugin, part of Anthropic's knowledge-work-plugins repository, makes this its first preflight check. The plugin's bundled MCP connectors, which link Claude to Zoom, need bearer tokens exported as environment variables, and two commands show whether those variables hold anything:

```bash
echo "${ZOOM_MCP_ACCESS_TOKEN:+set}"
echo "${ZOOM_DOCS_MCP_ACCESS_TOKEN:+set}"
```

The first line covers the Zoom MCP token and the second covers the Zoom Docs MCP token. If either command prints nothing, Tobias must export the relevant token, following the skill's `concepts/oauth-setup.md` guide. The plugin's README shows the form of the export:

```bash
export ZOOM_MCP_ACCESS_TOKEN="your_zoom_user_oauth_access_token"
```